**Q: How should I decide what to expose as a tool in my agent?**

Pick the primary actions you want the agent to take. Anthropic's September 29, 2025 article on the Claude Agent SDK calls tools the primary building blocks of execution for an agent. Because tools are prominent in Claude's context window, they are the primary actions Claude considers when deciding how to complete a task. For that reason Anthropic advises being conscious about tool design so as to maximize context efficiency. In its example email agent, Anthropic says it might define tools like `fetchInbox` or `searchEmails` as the agent's primary, most frequent actions.